**`kubectl describe` on `cma-environment`**

`kubectl -n cma describe secret cma-environment` shows the expiry of the environment key that the Helm charts created for a self-hosted Claude Managed Agents install on Kubernetes. The `-n cma` flag selects the namespace where the dispatcher and the sandbox pods run. Environment keys are valid for 365 days, so the date tells you how much of that period remains.

```bash
kubectl -n cma describe secret cma-environment
```